A mobile app lead named Kwame has marked up several lines of a code change and wants to know what text he will be pasting into Claude, in particular whether file names and line numbers come along.

They do. In the playground skill's diff review template, from the playground plugin in the GitHub repository anthropics/claude-plugins-official, the `updatePromptOutput()` function builds a structured code review format. The text starts with "Code Review Comments:". Each commented line then contributes a location line marked 📍 with the file and line number, a "Code:" line with the trimmed line content, and a "Comment:" line:

```javascript
output += `📍 ${file}:${lineNum}\n`;
output += `   Code: ${content.trim()}\n`;
output += `   Comment: ${comments[lineId]}\n\n`;
```

Here `comments` is the object mapping each line's identifier to its comment text. When it holds no comments, Kwame's prompt panel shows "Click on any line to add a comment..." instead.